A frontline sales manager at a telecom reseller notices that her reps don't reach their first customer until late morning. The early hours go to checking open deals and rereading what has happened with each account. She is looking for an account of how another revenue leader sees that time being recovered.

Alexa Vignone, President and Chief Revenue Officer of Salesforce, spoke to this point about Salesforce in Claude, the plugin Anthropic built with Salesforce and released in beta. She said that with it, "sellers can start the day with the pipeline review already done and the account history already there." She added: "That time goes straight back into customer conversations." The statement is Vignone's own, and she leads revenue at the company that helped build the plugin, which the manager can weigh when she reads it.